The Anthropic Streaming API is the starting point for adding streamed replies to a customer support chatbot built with Claude, and three more steps complete the work:

1. Use the Anthropic Streaming API to support streaming responses.
2. Set up the front end to handle incoming chunks of text.
3. Display each chunk as it arrives, which simulates real-time typing.
4. Add a mechanism that saves the full response, so users can view it if they navigate away and return.